The README of the Claude Skills Cookbook, `skills/README.md` in Anthropic's `anthropics/claude-cookbooks` repository, lists two Claude support articles among its resources. The first, "Teach Claude your way of working using Skills," is described as a user guide for working with Skills. The second, "How to create a skill with Claude through conversation," is described as an interactive skill creation guide. Both are hosted on support.claude.com. Skills, in this context, are packages of instructions, executable code and resources that Claude can discover and load dynamically.